**Reported and unreported findings in anthropic-sdk-ruby reviews: a comparison**

REVIEW.md for the Anthropic SDK for Ruby tells reviewers both what to raise as Important and what to leave alone. A caller builds a request like this one from the README:

```ruby
message = anthropic.messages.create(
  max_tokens: 1024,
  messages: [{role: "user", content: "Hello, Claude"}],
  model: Anthropic::Model::CLAUDE_OPUS_5_6
)
```

SDK code that validates, reorders, defaults or drops part of such a request is reported. The absence of client-side validation for it is not.

| Topic | Reported as Important | Not reported |
|---|---|---|
| Validation | A client-side copy of validation that the API does | Missing client-side validation |
| Runtime checks | A new check, outside the listed exceptions, that the code could go on without | A missing check of an API response, or a missing type check of input the caller's types cover |
| Code structure | A middleware, or a middleware API for users, built from separate request and response hooks | A `Data.define` or `Struct.new` hidden from users by `private_constant` or an `Internal` namespace |

REVIEW.md defines a middleware as an object with `#call(req, nxt)`.

Reviewers are also told not to suggest a missing check as an idiom or for robustness. That silence has two exceptions. One is a value that decides a security or permission question. The other is reading into an error body that may not be an object, where the read would otherwise throw, though the fields it reads still pass through as-is.

Two further topics stay out of a review: `String#downcase` on a header name as sensitive to the locale, and whatever an application can do to its own process, credentials or telemetry.